An IT administrator receives a request from the talent team, who want to link their hiring system to Claude. He has two questions before approving it: how the connection is authorized, and whether an interviewer with limited access could end up seeing or changing more than usual.

The Ashby listing in the Claude marketplace speaks to both. It states that "Ashby connects Claude to your live recruiting data through secure user-level OAuth." OAuth is the authorization method, and here it operates at the level of the individual user. On the second question, the listing says: "Every request and action respects your existing permissions and your data stays protected."

By the listing's account, then, the permissions that the interviewer already holds apply to lookups, and they also apply to actions such as adding notes, moving stages or sending emails. These statements are the listing's own claims about the Ashby plugin.